Two call paths clutter the backend of a quiz generator for chemistry teachers. The first asks Claude Fable 5.2 (`claude-fable-5-2`) for questions; the second, written by hand in Go, resends the prompt to another model after a policy decline. The developer wants one call that returns one result.

Server-side refusal fallbacks, a beta feature, do this. The request names a fallback model, for example `anthropic.ModelClaudeOpus4_8`. When Claude Fable 5.2 declines on policy grounds, the fallback model re-serves the request inside the same `client.Beta.Messages.New` call, so the app does not resend anything.

In the Claude Go SDK, the request carries `Fallbacks` and the beta `anthropic.AnthropicBetaServerSideFallback2026_07_01`. Fallbacks are opt-in; a refused request without them simply stops.

This is documented only for the Claude API and Claude Models on Google Cloud (Anthropic managed). Elsewhere, use the client-side middleware from `lib/betafallback`.